**Q: What does Claude do for campaign planning at Anthropic?**

According to Anthropic's Enterprise AI Transformation Guide, the company's marketing teams use Claude to generate multiple creative variations quickly during campaign planning. Having several versions in hand lets the teams test different messaging approaches and identify which ones resonate with their target audiences. Anthropic notes the timing of this step: the testing happens before the teams commit resources to production. The guide lists this alongside Claude's other marketing use at Anthropic, which is drafting content such as blog posts and product announcements.